# Questions and answers: uploading a custom skill to the Claude apps

**Where does uploading fall in the testing process?**
Third of five steps. A custom skill, meaning a folder with a `SKILL.md` file of instructions, should first have its files checked and then be tried in Claude Code if you use it. After the upload, confirm that Claude loads it and measure whether the output gets better.

**Where can I upload?**
To your own account, through claude.ai or the Claude desktop app.

**What must my organization allow?**
On Team and Enterprise plans, skills must be turned on, and so must the organization-wide **User-created skills** or **Members can create plugins** toggle. Enterprise adds a condition for members who have custom roles: one or more of those roles must include **Create skills**. If the toggle or the role stops you, the upload choice is absent and you should ask an Owner to change the setting.

**Which files are accepted?**
A ZIP file, a `.skill` file, or one `.md` file with `name` and `description` fields in its frontmatter.

**What do I click?**
1. On the web, go to claude.ai/customize/skills/yours. In the desktop app, select **Customize** in the sidebar and then **Skills**, or select **Plugins** where the sidebar shows that instead.
2. Select **Add**, then **Upload skill**. Use **Upload plugin** if **Upload skill** isn't in the menu.
3. Drop in the file or browse for it.
4. Select **Upload** if the button is shown.

**Why did my upload begin without a button?**
On the **Plugins** page, **Upload skill** starts as soon as you add the file.